**Q: I dislike long-lived secrets, and our CI platform has an identity provider. Is there a way to administer our Claude Console organization without storing an admin key?**

There is: a token with the `org:admin` scope. It suits an automated job whose platform has an identity provider, like yours, and also a person working at a terminal. The token is short-lived and acts as a person or a service account, whereas a Console Admin API key is a stored secret owned by the organization. Automated jobs get the token through Workload Identity Federation, and people sign in with the `ant` CLI.

Two limits matter. When `org:admin` is its only scope, the token can't call Claude. It also can't read the Compliance API's Activity Feed.